Payment card data is the focus of one framework summarized in Anthropic's Operations plugin, and the key requirements given for it are encryption, access control and vulnerability management. That framework is PCI DSS. The summary comes from the plugin's `compliance-tracking` skill in the anthropics/knowledge-work-plugins repository, which also covers SOC 2, ISO 27001, GDPR and HIPAA.